# Engineer's notebook: watching a long-running Claude API agent

These illustrative entries track a data-cleanup agent that uses prompt caching, with a `cache_control` breakpoint marking the end of the reusable prefix.

**Monday.** The agent ran all afternoon, and its final response lists about 4K `input_tokens`. I briefly feared truncation. Adding `cache_creation_input_tokens` and `cache_read_input_tokens` to that figure accounted for the whole history; the cache had served the bulk of it.

**Tuesday.** I recorded a baseline for a healthy run. Reads are large and rise on every turn. Writes are small beside the conversation. `input_tokens` covers nothing more than the tail following the last breakpoint.

**Wednesday.** A colleague added a dynamic status field to the system prompt, and every request began to miss. This is the usual way caching fails: it works at first, and a later edit breaks it. History-rewriting features and nondeterministic tool lists do the same damage, and such regressions can sit unnoticed for months. We reverted the edit and agreed to recheck `usage` after any change to prompt assembly.

**Thursday.** Writes jumped to nearly the full conversation on each request, yet the payload diff showed the overlap byte-identical and cache diagnostics flagged nothing. The cause was turn length. A new workflow chains tool calls one after another, so a single turn appends more than 20 positions and the previous cache entry drops outside the 20-block lookback window. Monday's turns held plenty of calls too, but they were parallel, and each parallel run counts as one position.

**Friday.** With shorter turns, the Tuesday pattern returned.